**Design note: what stays with Anthropic under Enterprise Frontier Safeguards**

Enterprise Frontier Safeguards (EFS) on Claude Platform lets an organization bring its own storage and perform its own review. A data-flow design should not assume that EFS reaches every kind of request, because two features keep data with Anthropic.

*Batch API batches.* Anthropic stores batches regardless of the Anthropic Human Review setting, which controls whether a small team at Anthropic reviews the findings of automated safety monitoring. This holds in EFS workspaces as well, and the organization's reviewers can't review batch requests in them. Availability has its own rule: batches can be sent with review off unless the organization has a Legacy Zero Data Retention (ZDR) arrangement. Such an organization is excluded even in workspaces already moved to EFS, and should use the Messages API or submit batches from a workspace with review on.

*Claude Managed Agents sessions.* Anthropic stores the data of each session, prompts and responses included. EFS does not cover that data.

*The record of access.* Access Transparency produces an `anthropic_access` event whenever a person at Anthropic views the organization's data and the access is within its coverage. That coverage does not extend to every piece of data in the organization, so the events should not be treated as a complete account of all of it.

*Platform constraint.* A team on Claude Platform on AWS or Claude Models on Google Cloud (Anthropic managed) can turn off Anthropic Human Review only by using EFS, so any design there with review off is an EFS design and is subject to these boundaries.